**I spend half my day flipping between windows to look up client plans. If I hook Conquest up to Claude, can I check on a client without leaving the conversation?**

Yes, that is the use that the Conquest MCP Server listing describes. Once Conquest is connected to Claude through this server, a user can pull up a client's plan, see how the client is progressing toward their goals, and explore strategies from Strategic Advice Manager® (SAM), Conquest's AI expert system. The listing in the Claude marketplace says that all three can be done "without context switching."